A public library's catalogue assistant on `claude-haiku-5-5` builds its tool list per request: a hold-placing tool appears only when the patron is signed in. After summaries of long reading-advice chats, requests that resend Claude's recent thinking have started to fail for patrons who signed in midway.

The varying tool list is the likely cause. In compaction on the Claude API (beta, header `compact-2026-09-04`), turns that follow the compaction block are kept turns. On a model with preserved thinking, their thinking blocks stay valid only while `system` and `tools` are identical in three places: the requests that produced the thinking, the compaction request, and every request after it. The one exception is a tool marked `defer_loading: true` that nothing has referenced.

The developer should fix `system` and `tools` for the conversation and send those same values each time, appending any tool change to `messages` instead.